# Chapter excerpt: explicit specifications and Claude Opus 4.8

Claude Opus 4.8 interprets what it is given literally and explicitly, and the trait is strongest at lower settings of the effort parameter, which trades capability for speed and cost. A request that was never made is not inferred. Developers gain precision and less thrash, and the model generally performs better for carefully tuned API prompts, structured extraction, and pipelines in which predictable behavior matters.

The trait places a duty on the prompt author. An instruction attached to one item stays with that item, because Claude Opus 4.8 will not silently carry it over to others. Broad intent has to be written down, as in "Apply this formatting to every section, not just the first one."

Visual design rewards explicitness too. Claude Opus 4.8 has a persistent default look, and two approaches move it reliably. The first is to specify a concrete alternative, since the model follows explicit specs precisely. The second is to have it propose options before building, which breaks the default and puts the choice with users.

Anthropic's sample brief for a supplement brand's landing page illustrates the first approach. It fixes:

- **Palette:** `#E9ECEC, #C9D2D4, #8C9A9E, #44545B, #11171B`
- **Corners:** a 4px radius on cards, buttons, inputs and media frames
- **Sub texts:** set in Alumni Sans SC
- **Button hovers:** `transition: all 160ms ease out`
- **Order of the page:** hero, benefit grid, a formulation or ingredients section, then a CTA

The corner rule lists every element type that it covers, so its scope is stated as plainly as in the formatting example above.